Writing only `db` is the wrong way to point a Claude Code hook at an MCP server that ships inside a plugin called `my-plugin`. Plugin-bundled servers are addressed as `plugin:my-plugin:db`, which combines the word `plugin`, the plugin name, and the server name with colons, following the pattern `plugin:<plugin-name>:<server-name>`. This scoped name, rather than the bare server key, belongs in the `server` field of an `mcp_tool` hook.